`ZoomVideoSDKInitParams` is the struct passed to `initialize` when starting the Zoom Video SDK, and the Zoom plugin's Windows session join example sets six of its fields. The domain is `https://zoom.us`, logging is on with the file prefix `zoom_video_sdk`, and the video, share and audio raw data memory modes all take the heap value.

```cpp
ZoomVideoSDKInitParams params;
params.domain = L"https://zoom.us";
params.enableLog = true;
params.logFilePrefix = L"zoom_video_sdk";
params.videoRawDataMemoryMode = ZoomVideoSDKRawDataMemoryModeHeap;
params.shareRawDataMemoryMode = ZoomVideoSDKRawDataMemoryModeHeap;
params.audioRawDataMemoryMode = ZoomVideoSDKRawDataMemoryModeHeap;
```